**Q: What makes a Claude Cowork prompt good or bad?**

Mostly how much context it supplies up front. Anthropic's Claude Cowork Product Guide puts it this way: "A good Claude Cowork prompt front-loads context; a bad one makes Claude Cowork guess." Front-loading means giving Claude Cowork what it needs in the request itself. In the guide's examples, "Find anything important in Slack" is less effective because it leaves the channels, the time range and the meaning of "important" unstated. The effective version names the channels and senders to check, limits the search to the last 72 hours, lists what to surface, and says to ignore standups and bot posts.